Marguerite runs a book club app and is adding video meetings herself in Flutter. She wants people who join late to see everyone already in the room, and she wants faces to appear and disappear as members come and go.

The remote media rendering pattern in the partner-built Zoom plugin, from Anthropic's knowledge-work-plugins repository, describes this for the Zoom Video SDK. When the app joins a session, it fetches the current users and renders the local preview, meaning the member's own camera view, plus a remote tile for the others. After that, two events keep the screen current: on `onUserJoin` and on `onUserLeave`, the app refreshes the participant list and rerenders.

The fetch at join time covers people who were present before Marguerite's member arrived, and the two events cover everyone who enters or leaves afterward.